**Handing a custom tool's output back to the agent in Ruby**

After your Ruby program has run a custom tool for a Claude Managed Agents session, the output has to go back linked to the call that asked for it. The link is the id of the `agent.custom_tool_use` event, such as `"sevt_abc123"`, placed in `custom_tool_use_id`. Put the output in `content` and send everything through `client.beta.sessions.events.send_` as an event typed `user.custom_tool_result`.

```ruby
client.beta.sessions.events.send_(
  session.id,
  events: [{
    type: "user.custom_tool_result",
    custom_tool_use_id: "sevt_abc123", # the agent.custom_tool_use event's id
    content: [{type: "text", text: "All 42 tests passed."}]
  }]
)
```